**Which endpoint changes a resource that's already attached to a Managed Agents session?**

*I have an agent session running with a repo attached. What do I call to update that attachment?*

Use the Claude API's Update Session Resource endpoint: `POST /v1/sessions/{session_id}/resources/{resource_id}`. It belongs to the Managed Agents beta and updates one resource attached to an agent session. The method is POST, and the URL names both the session and the specific resource. The example requests send the beta header `anthropic-beta: managed-agents-2026-04-01`. What you can change is narrow: the request body holds a single field, `authorization_token`, which supplies a new token for the resource, and currently only `github_repository` resources support token rotation.